Two mix-ups are called out as common early mistakes when a Zoom integration begins: taking the Meeting SDK for the Video SDK or the reverse, and confusing Zoom's REST API with MCP. Heading off early errors, and those two pairs especially, is one of the stated functions of the entry skill in the Zoom plugin for Claude, a partner-built plugin in anthropics/knowledge-work-plugins on GitHub. The skill that carries this aim is `start`.